After replaying history, a Claude Managed Agents client has three jobs on the live stream: pass over live previews, handle each event only once, and stop at the right moment. TypeScript code that does all three, given a set of seen IDs and your own `handle` function:

```ts
for await (const event of stream) {
  if (!('id' in event)) continue
  if (!seenEventIds.has(event.id)) {
    seenEventIds.add(event.id)
    handle(event)
  }
  if (event.type === 'session.status_terminated') break
  if (event.type === 'session.status_idle' && event.stop_reason.type !== 'requires_action') break
}
```

Previews arrive without an ID, so they cannot be checked against the set. The guard that filters them out is `'id' in event`.